**Connected** shows beside the key in the Claude Console, yet the developer of a library catalog assistant is uneasy. Her AWS CloudTrail log has a cluster of access-denied errors from the same moment, and she is tempted to loosen the key policy until they disappear.

No policy change is called for. With customer-managed encryption keys (CMEK) on AWS KMS, each check of the key in Claude adds four access-denied errors to CloudTrail, and they are expected. The count follows the number of checks: one check adds four entries and two checks add eight. On Claude Platform, the result beside the key is what to read after clicking **Verify**: **Connected** appears when the check passes, and **Connection failed** is the cue to troubleshoot. If the four entries clutter her log, she can filter them out.